**Q: Do I have to build custom "save" and "recall" tools so a Claude Managed Agents agent can use a memory store?**

You don't. A memory store (beta) is a workspace-scoped collection of text documents optimized for Claude. Attaching one to a session mounts it as a directory in the session's sandbox, and the agent reads and writes there with the file tools it already uses on the rest of the filesystem.

The prerequisite is the agent toolset, which you have to enable when creating the agent.

Two setups differ. On Amazon Bedrock, the agent reaches the store through memory tools that the service runs, with no mounted directory. On self-hosted sandboxes, the directory is a downloaded copy kept in sync with the store instead of a live mount.